**Q: Where should I keep the tokens my Zoom app gets? I have both Redis and a regular database available, and I'd rather not guess.**

The answer depends on the OAuth flow. The Zoom plugin's OAuth flows guide, found in Anthropic's knowledge-work-plugins repository, lists ephemeral (short-lived) storage in Redis for tokens from Server-to-Server (S2S) OAuth and the Chatbot flow. For tokens from User OAuth and Device Flow, it lists persistent storage in a database.

The two Redis flows are those with a 1-hour access token and no refresh token, where the app simply requests a new token on expiry. The two database flows are the per-user ones, whose refresh tokens commonly last about 90 days.